**Before anyone logs in, does Claude Code still go out and check for updates or load the plugin marketplace? I expected to have to block those.**

Not with the managed settings in place. The managed settings that connect the standalone Claude Code command-line tool to Claude for Government turn off the tool's background connections before sign-in. Three are covered: release notes, update checks, and the official plugin marketplace.

The behavior comes from those managed settings, so confirm they are on the device. The same settings hold the Claude for Government gateway address, which the tool does need to reach over HTTPS on port 443 for sign-in, organization settings, and model inference. This applies to the standalone command-line tool, as distinct from Code sessions in Claude Desktop.